Sample outputs placed in a prompt need to reflect the behavior a writer hopes to see and should contain as little as possible of any unwanted pattern. Anthropic gave that warning on November 10, 2025, and explained it by how closely Claude 4.x and similar advanced models attend to the details of examples. It appeared as an "Important note for modern models" in the article "Best practices for prompt engineering for 2026."